**Getting better diagnoses of eval failures**

Working out why cases failed and what to change is a separate job from producing the outputs an eval scores. An app under test can therefore stay on its own model while a stronger one studies the transcripts and suggests edits, an arrangement that often pays off. The `/claude-api hillclimb` workflow permits this split as long as the user has no objection: the model used for diagnosis is independent of the model under test.